Every turn, or only this one? A developer using the Claude API answers that question before writing an instruction about how much Claude should reason. A change for the whole conversation belongs in the system prompt. A change for one turn is appended to that turn's user message, which keeps the cached prompt as it is. Both are forms of prompt guidance for adaptive thinking, added once the chosen effort level has proved to give too much or too little thinking.